# Steering a long conversation from its tail

Long conversations on the Claude API accumulate a cached prefix: the stored leading portion of the prompt that later requests reuse as long as its bytes are unchanged. New content at the end of `messages` cannot disturb what precedes it. A message that arrives at turn 5 leaves everything before turn 5 cached, and for this reason dynamic context is sent in `messages` and kept out of the system prompt.

Effort can be steered from the tail as well. Suppose a data-analysis session on Claude Sonnet 5.6 reaches a harder stage. Editing the request's top-level `effort` would invalidate the messages cache. With the beta `mid-conversation-output-config-2026-07-01`, on a platform that supports it, the application appends an empty system message and the messages cache survives:

```json
"messages": [
  ...history,
  {"role": "system", "content": [], "output_config": {"effort": "<new level>"}},
  {"role": "user", "content": "Now fit the full model."}
]
```

The new effort governs later turns. Standing alone, the message is valid at any position, but the application should insert it after all content already sent and leave it at that spot. Next to a system message that has content, both must follow the usual placement rules. Timing has one exception: if the preceding turn holds nothing but `tool_result` blocks, the change is held until a user turn supplies new input.

Two settings should not change mid-conversation at all. Tool definitions render first, at position 0, so adding, removing or reordering one invalidates the entire cache. Switching from Claude Sonnet 5.6 to another model does too, because each cache belongs to one model.